A developer maintaining a documentation generator is migrating to Claude Fable 5.2. On her checklist is rewriting the text that describes the tool for launching helper agents, just in case the new model overuses it.

That rewrite may be unnecessary. A subagent tool's description should change only if Claude Fable 5.2 starts more subagents (helper agents) than the tasks need. A new description is most useful where the harness, the code and prompts around the model, already invites delegation and subagents make up a large share of token use. If her tool has a plain description and nothing else in her prompts asks for delegation, she likely needs no new one.

Should testing show too many subagents, she first reviews any lines in the system prompt, skills or agent files that tell the model to delegate.